`anthropic.BetaManagedAgentsWebFetchToolConfigParams` and `anthropic.BetaManagedAgentsWebSearchToolConfigParams` are the Go SDK structs that configure `web_fetch` and `web_search`, the two web tools of the Claude Managed Agents agent toolset. Each has an `Enabled` field, and `anthropic.Bool(false)` turns that tool off. The first struct goes under `OfWebFetch` and the second under `OfWebSearch`, as separate items of the toolset's `Configs` slice.

```go
webOff := []anthropic.BetaManagedAgentsAgentToolConfigParamsUnion{
    {OfWebFetch: &anthropic.BetaManagedAgentsWebFetchToolConfigParams{Enabled: anthropic.Bool(false)}},
    {OfWebSearch: &anthropic.BetaManagedAgentsWebSearchToolConfigParams{Enabled: anthropic.Bool(false)}},
}
// assign webOff to Configs in BetaManagedAgentsAgentToolset20260401Params
```